# Lab: reading the Terraform plan before revoking Anthropic's access to an EFS bucket

This exercise is for an Amazon S3 bucket that was set up with Terraform as customer-owned storage for Enterprise Frontier Safeguards (EFS, in beta). It assumes the delete of the bucket's External Storage, Anthropic's record of the bucket, has already finished.

**Task 1: find the command.** Change into the folder that holds the bucket's Terraform file. The file's header contains a removal command. Run it with the region and the values used at setup. Terraform warns about `-target`, and those warnings are expected.

**Task 2: judge two plans.**

- Plan A lists only resources of type `aws_iam_role` and `aws_iam_role_policy`.
- Plan B lists those types and one resource of another type.

Type `yes` for Plan A. Do not confirm Plan B, because the goal is to remove the roles and their policies alone so that the data is kept.

**Task 3: predict a shortcut.** A colleague proposes `terraform destroy` with no `-target`. The command fails and destroys nothing. The key, the bucket, the bucket's settings and its bucket policy all carry `prevent_destroy`.

**Task 4: list what remains.** The Sealed Safety Data is still in the bucket and stays until you delete it. If the bucket holds Transcripts and Safety Cases, its lifecycle rules keep expiring them until the rules are changed.

**Task 5: undo it.** Applying the configuration later creates the roles again, and the bucket shouldn't be selected for a workspace before then. CloudFormation has no equivalent: redeploying the template leaves Anthropic without access, so those users contact their Anthropic account team before selecting the bucket.